A dean must speak to a faculty committee that doubts students should be taught to use AI at all, and he wants to know how advocates frame the argument.

Esan Durrani, CEO and co-founder of StudyFetch, an education company that builds on Claude, uses a comparison with office software. In Anthropic's case study he said, "Today's students need to master AI just like previous generations learned word processing." He described making this point to institutions during demonstrations: "we remind them how teaching students to use Microsoft Word or Google Docs became essential. AI is that next essential skill." The case study says StudyFetch views AI as more than an educational tool and calls it a fundamental skill for the future workforce. The dean should present this as the position of a company that makes an AI learning platform.